**`user_profile_not_billable` may stand in for another `403`**

`user_profile_not_billable` can come back for a Claude API request that equally fits `user_profile_billing_not_authorized`, and the reverse also happens. Both are `403` codes in Claude Platform OAuth linked billing (beta), and a request that matches causes of each may receive either one. An example is a request sent with the wrong credential on behalf of a customer who isn't linked. Route the two codes to shared handling, and consult the other code's causes whenever the returned code's causes don't account for the refusal.